**`desktopHome` and retention settings in Claude Desktop v4.16336.0**

`desktopHome`, a Claude Desktop managed configuration key, received a breaking change in v4.16336.0 (2026-11-03). At app launches after 12:00 PM PT on November 10, 2026, an unset `desktopHome` reads as `standard` even where `chatSessionRetentionDays` is set. The change matters for deletion, because new conversations that are Cowork tasks are deleted according to `coworkSessionRetentionDays`, not `chatSessionRetentionDays`. Administrators should set both retention keys, and they see a configuration warning where the two values differ.